**Q: Recurring alert check with Claude in Slack. Where do I set it up, and whose access does it use?**

Set it up in the channel where the posts should appear. Claude Tag (Claude in Slack) calls this kind of standing work a routine, and every routine belongs to a channel. It runs with that channel's connections, the tools an admin linked for the channel, so pick a channel whose connections cover what the job needs.

For example, send this in the channel that should receive the results:

```text
@Claude every 6 hours, check #alerts and post one line per item: 🔴 needs a person, 🟡 watch, 🟢 fine. Skip 🟢 unless something changed.
```

That channel can be a team channel or one containing only you and Claude.